**Update Service Account and archived accounts (Claude API, beta)**

The Update Service Account endpoint, `POST /v1/organizations/service_accounts/{service_account_id}`, does not work on archived service accounts. A service account is a named non-human identity within an organization, and once one is archived it cannot be updated. A request that targets an archived account returns HTTP status 400, so neither its `description` nor its `organization_role` can be changed through this endpoint.